A developer at a meal-kit subscription company has written a prompt that sorts customer messages into intents, pasted in three tickets by hand, and seen three sensible labels. She wonders whether that is enough to ship. It is not much evidence: how well a ticket routing prompt for Claude works is hard to know until it has been deployed in a test production setting and measured with evaluations.

Her next step on Claude Platform is to put the prompt inside a function that calls the Claude API, for instance with Claude Haiku 5.5 (`claude-haiku-5-5`), and returns the parsed result. She then runs test cases through it and compares the results with her success criteria. She should plan for rounds of revision, because prompts often need testing and optimization before they reach production quality.